A neighbourhood newsletter's editor wants the finished issue saved on her laptop. The volunteer's script currently scrapes the agent's chat replies and pastes them together, although the text already exists as a file in the session.

Claude Managed Agents session files can be downloaded directly. In the Ruby SDK, the beta method `client.beta.files.download` takes a file ID and returns content that is read by calling `.read`. Passing the result to `File.binwrite` puts it on disk. The file ID comes from listing the session's files first:

```ruby
files = client.beta.files.list(scope_id: "sesn_abc123", betas: ["managed-agents-2026-04-01"])
File.binwrite("output.txt", client.beta.files.download(files.data[0].id).read)
```

Here `scope_id:` is the session's ID, `files.data[0]` is the first file listed, and `"output.txt"` is the local name the script chooses. The `.read` call is the step that gets the contents out of the downloaded object.